**Internal policy: tagging claude.ai projects for cost reporting**

This policy applies to teams in our Claude Enterprise organization. Finance uses the beta project and project tag reports of the Usage and Cost Analytics API to charge work to cost centers, rank projects by expense, look up one project or code on request, and load per-project usage and cost into internal systems. The same reports can charge to client-matter numbers.

**1. Definitions.** A project tag has a tag key (for example, `cost_code`) and a value (for example, `CC-4410`). Tags are set on projects in claude.ai or through the Admin API.

**2. Tag before the work starts.** Reports attribute usage to the value that the project held when the usage occurred. A tag added in week three doesn't claim the usage from weeks one and two.

**3. Announce changes to finance.** When a project's value is changed or its tag is removed, earlier usage continues to appear under the old value. Editing a tag can't correct a past period, so finance needs the date of each edit.

**4. Report tag names exactly.** Engineers build the group-by value from the name on the tags page under **Organization settings** in claude.ai, written in lowercase with an underscore for each space. The form is `tags.claude_project[<tag key>]`, and only the bracketed key varies:

| Name on the tags page | Group-by value |
| --- | --- |
| Cost code | `tags.claude_project[cost_code]` |
| Client matter | `tags.claude_project[client_matter]` |

**5. Confirm prerequisites.** Reporting requires access to project tags. Consult the support article "Track spend by cost code with project tags" for who has access, how to set tags up, and which products record a project. Scripts that use an SDK or the `ant` CLI must run its latest version.